# Troubleshooting MCP Elicitation (Protocol Version 2026-07-28)

Elicitation is how a Model Context Protocol (MCP) server requests information from the user while handling a request. These entries cover situations that client and server developers can run into.

## A `tools/call` response has `inputRequests` instead of the tool's output

Check `resultType`. A value of `"input_required"` marks an `InputRequiredResult`: the server is waiting, and the client has to supply additional input before the request can be completed. This is the Multi Round-Trip Requests (MRTR) pattern at work. The `inputRequests` field holds one or more `elicitation/create` requests, so a client should not assume there is only one. After collecting the user's input, the client retries the original request.

## It is unclear whether the call finished

A `resultType` of `"complete"`, as on the final `CallToolResult`, means the request completed successfully. A result marked `"input_required"` is not the end of the exchange.

## A server never offers URL mode

Look at what the client sends in the `elicitation` capability of each request. An empty object, `{}`, declares form mode only, and servers must not use a mode that the client did not declare. A client that supports both modes sends:

```json
{ "elicitation": { "form": {}, "url": {} } }
```

## The client never sees the data from a URL-mode interaction

That behavior is intended. In URL mode the server provides a URL for the user to open, and the interaction happens out of band, so its data does not pass through the client. This property is what suits URL mode to sensitive flows such as entering credentials or authorizing with a third party over OAuth.